The `/product-legal:customize` skill in Anthropic's claude-for-legal repository edits a product counsel profile that has two areas devoted to launch review. "Launch review process" covers intake (Jira, Linear, Asana or a doc), the review SLA, launch tiering and PRD location. "Review framework" covers the categories that launches are reviewed against (privacy, IP, safety, claims, regulatory, accessibility, security, etc.) and how deep the review goes on each one.